**My client handles one elicitation and then expects the final result. Is that safe, or can an MCP server come back asking for more?**

It can ask again, so a client should be ready for several rounds. Under MCP SEP-2322 (Multi Round-Trip Requests, created 2026-02-03), a server may answer a retried tool call with another `input_required` result when the user's answer triggers a further requirement. In the Azure DevOps example, request id 1 calls `update_work_item` to resolve a bug, and the server asks for a Resolution. Request id 2 supplies "Duplicate", which requires a "Duplicate Of" work item ID, so the server asks for that. Request id 3 supplies the ID. These three calls form one logical request, and each has a new JSON-RPC id. The current MCP specification governs where it differs from the SEP.